**How to choose TRES Finance reports for a period close**

These steps follow the recommendations of `tres-report-advisor`, a skill in the TRES Finance plugin for Claude Code that suggests which report fits a task. Identifiers in parentheses are API types, used to generate a report programmatically.

1. **Begin with Ledger Reconciliation** (`RECONCILIATION_LEDGER`). It is the full on-chain versus book reconciliation, in 5 layers, and its Summary tab shows pass or fail at a glance. The skill makes it the starting point for a month-end close.
2. **Use something simpler if that is enough.** When only quantity movement is needed, without the on-chain comparison, Asset Roll Forward (`ASSET_ROLL_FORWARD`) rolls asset quantities forward and includes a safety check.
3. **Add Cost Basis Roll Forward** when cost basis movement is also required.
4. **Turn to Revaluation** (`REEVALUATION`) for unrealized gains, mark-to-market and impairment.
5. **Check journal entries on both sides of the ERP sync.** ERP Pre-Sync (`PRE_SYNC_JOURNAL`) previews entries, so misconfigured transactions can be found before they reach the enterprise resource planning system. ERP Post-Sync (`POST_SYNC_JOURNAL`) is the audit trail of synced entries; it confirms what was actually sent and is the place to check for failed syncs.
6. **Prepare for auditor requests.** The skill says auditors typically want Asset Roll Forward for quantity movement, Cost Basis Roll Forward for cost basis movement, Ledger Reconciliation for the full reconciliation package, and Organization Wallets (`INTERNAL_ACCOUNTS`), the wallet and account inventory, as the wallet registry. It recommends whichever combination matches the auditor's specific request.